**Choosing among three ways to fail in a Python MCP tool**

A failed tool result should carry an explanation for Claude and have its `isError` field, which signals failure, set to true. Version 2 of the MCP (Model Context Protocol) Python SDK treats three candidate lines differently:

```python
return {"error": "..."}   # message sent, isError not true
raise ValueError("...")   # message not sent, isError true
raise ToolError("...")    # message sent, isError true
```

The first makes a failure look like a successful answer, and the second leaves Claude guessing at the cause. Only the third meets both needs, which is why a tool should report its failures with `ToolError`.